**Avoiding duplicate events after a reconnect (Claude Managed Agents, Ruby SDK)**

After rejoining a running Managed Agents session, a Ruby program may meet one event in both the history and the live feed. Deduplicating by id solves this. Start the live connection so it buffers while you work, gather every historical id into a `Set`, and then process only unseen live events, adding each id on arrival. The live side is `stream_events`; the history side is `list` with `auto_paging_each`, both under `client.beta.sessions.events`.

```ruby
require "set"

stream = client.beta.sessions.events.stream_events(session.id) # buffers
seen_event_ids = Set.new
client.beta.sessions.events.list(session.id).auto_paging_each { |past| seen_event_ids << past.id }

stream.each do |event|
  next if seen_event_ids.include?(event.id)
  seen_event_ids << event.id
  puts "#{event.type}: #{event.id}"
end
```